To turn a signed cURL call to Claude in Amazon Bedrock into one that uses a bearer token, first strip out the signing pieces, including the `--aws-sigv4` and `-u` options and the `x-amz-security-token` header. The token, which AWS calls an Amazon Bedrock API key, then travels in a header of the direct HTTP request. One accepted form is:

```http
Authorization: Bearer <token>
```

The other puts the token in `x-api-key`.